**Rally MCP: a Claude marketplace plugin for research teams**

Rally's MCP server appears among the plugins in the Claude marketplace under the identifier rally-mcp. It connects Rally to an agentic recruitment workflow, so that an AI assistant can work with a team's Rally account through a set of tools. The listing names its intended audience as "research teams who want to accelerate synthesis, recruiting, and study planning without leaving their AI environment."

The plugin's description covers four kinds of work. A user can search their participant pool, meaning the people available to take part in research, by asking in natural language. Studies and interview sessions can be managed from the same place. Recorded transcripts and survey responses are accessible too. Finally, a new study can be drafted through conversation with the assistant.

Access has a stated boundary. According to the listing, everything done through the server respects the permissions that the user already holds in Rally, and the assistant sees only what that user's account is authorized to view. A transcript or survey response outside the account's permissions is therefore outside the assistant's view as well.

The marketplace page also carries a caution: users should only use plugins from developers they trust. The reason given is that Anthropic does not control which tools developers make available, and it cannot verify that those tools will work as intended or that they won't change.